**An endpoint outside both ZDR and HIPAA eligibility**

Eligibility for zero data retention (ZDR) and eligibility for HIPAA are recorded separately on Claude Platform, yet one feature can miss both. That is the case for MCP tunnels, the research preview that lets Claude call Model Context Protocol servers kept on a private network. Each program shows "Not eligible" for it. The Claude API path to which those two results apply is `/v1/tunnels`.